Getting a widget that Claude made onto an iPhone or iPad Home Screen begins with opening the Claude app once, which delivers the widget to the device. Next, a touch and hold on the Home Screen leads to "Edit" and "Add Widget." After choosing Claude, swiping to Widgets in the preferred size and tapping "Add Widget" brings up a sheet. There, "Choose" lets the person tap their widget, and a tap outside the sheet dismisses it. These custom widgets in Claude for iOS are in beta on Pro, Max, and Ultra.